**Does the sample test-failure command in the command-development skill go ahead and fix every failing test on its own?**

No, it analyzes the failures and then asks what to do. The example "Analyze test failures" slash command in the `advanced-workflows.md` reference (plugin-dev plugin, Anthropic's `claude-plugins-official` repository) first categorizes failures as flaky, consistent, or new versus existing. It ranks them by impact (critical path vs edge case), frequency (always fails vs sometimes) and effort (quick fix vs major work). For each failure it produces a root cause hypothesis, a suggested fix approach and an estimated effort. It ends by offering three choices:

```markdown
Would you like me to:
1. Fix highest priority failure
2. Generate detailed fix plans for all
3. Create GitHub issues for each
```